Older Go programs that handle files for Claude may still attach a beta header to their Files API requests. That step is a leftover: the Files API is out of beta, and the Anthropic Go SDK from 1.65.0 onward exposes it as `client.Files` with no header needed. The value to look for, and to migrate away from, is `files-api-2025-04-14`.